"Never stop, whatever happens" was a developer's first draft for an agent that assembles grant applications for a community orchestra. She then realized that some forms need a figure only the treasurer knows.

For Claude Fable 5.2, Anthropic's "Finishing work" system prompt makes stopping rare without ruling it out:

```text
Stopping before the task is complete is very rarely merited, as in when the task can't move forward without user input, or where the blocker is deliberate and should not be worked past. This does not override the need for confirmation on risky or destructive actions.
```

The missing figure fits the first example if nothing else can advance without it. A deliberately restricted document fits the second. Anthropic offers the text as a starting point to adapt, so she can add what counts as required input for these applications.